After each run of `/standup` in Claude Cowork, Ingrid, a staff engineer at an energy company, makes the same corrections: use the team's status labels, check two more channels, follow the house template. Next week she has to give all that feedback again.

A plugin skill such as `/standup`, from the Engineering plugin, is only a starting point. Cowork lets her customize it with her own practices and expertise, or save the work she has just done as a skill of her own. At the end of the task she types:

```
Make what we've done in this task so far into a skill, or edit the /standup skill with my feedback.
```

It takes a few minutes of conversation, and from then on the skill runs with her standards.